**Pre-populating suggestions with the document-critique template**

The document-critique template in Anthropic's playground plugin gives three steps for building a critique playground, an interactive HTML review page, for a specific document. First, read the document content. Second, analyze it and generate suggestions with specific line references, clear and actionable suggestion text, and category tags (clarity, completeness, performance, accessibility, ux). Third, embed both the document content and the suggestions array in the HTML.